Dana is the only in-house litigator at a manufacturer, and she tracks about twenty disputes in scattered notes. A new complaint arrives, and she wants it recorded the same way as every other dispute so that she can compare them later.

The `/matter-intake` skill in the litigation-legal plugin of Anthropic's claude-for-legal GitHub repository handles this. For each new matter it appends one structured YAML row, following the log's schema, to this file:

```
~/.claude/plugins/config/claude-for-legal/litigation-legal/matters/_log.yaml
```

The row is added to the shared log alongside existing matters. Uniformity is the reason: every matter goes through the same intake so the portfolio stays comparable, and uniform rows in `_log.yaml` let the plugin's status skill roll them up. The narrative that a row can't capture goes into a separate `matter.md` file for that matter.